**Comparison: the event list and the test screen in the Zoom plugin's React Native example**

Anthropic's knowledge-work-plugins repository on GitHub includes a partner-built Zoom plugin for Claude. Its Event Handling Pattern example, written for React Native apps that use the Zoom Video SDK, contains two lists with different jobs. One names the events to prioritize, and the other names the parts of a baseline custom interface.

| | Prioritized events | Custom UI baseline |
|---|---|---|
| What it describes | The events that an app should prioritize | A single custom session screen |
| Number of entries | Four groups | Five elements |
| Contents | Session join/leave and error events; user, video, audio and share status changes; chat and command channel events; recording/transcription status events | Join/leave actions; local controls (mute-unmute, video on-off); device controls (camera switch, speaker toggle); remote participant video tiles; a timestamped event log panel |

The event list sits under the example's main recommendation. Listeners, the code that receives SDK events, should be attached early, and every event type should pass through one centralized state handler.

The screen is intended as a production-like test surface. According to the plugin's example, an interface this minimal lets a developer validate the core media and event paths quickly, with no dependence on the complexity of sample navigation.

The two lists overlap only in part. Joining, leaving, audio and video appear on both sides. Chat, the command channel, share, recording and transcription are among the prioritized events, but the baseline screen lists no dedicated control for any of them.